**Q: Writing a thin client for service account archival in the Claude API. Is the version header mandatory, and do I get a body back or just a status?**

The `anthropic-version` header is an optional string on the Archive Service Account endpoint, `POST /v1/organizations/service_accounts/{service_account_id}/archive`. If you send it, it looks like this:

```
anthropic-version: 2026-10-21
```

You do get a body. On success the Claude API responds with HTTP 200 and a `ServiceAccount` object, which represents the named non-human identity within your organization that you archived. It includes values such as `id`, `name` and `archived_at`, so your client should parse the JSON response. Authentication is not optional: the endpoint requires an OAuth access token with the `org:admin` scope and does not accept Admin API keys.